Looking through AWS KMS, a new hire on an insurance-quote assistant finds two keys related to Claude and assumes one is a leftover duplicate. One key came with the bucket that holds the workspace's safety data, and the other is attached to the workspace itself.

These are two different keys. The bucket belongs to customer-owned storage, a feature of Enterprise Frontier Safeguards (EFS, in beta) on Claude Platform that keeps a workspace's Sealed Safety Data in the customer's own cloud account. Its KMS key is the bucket's default encryption key, so it encrypts what Anthropic writes into that Amazon S3 bucket. The customer-managed key attached to a workspace is separate from it.

Attaching a customer-managed key to a workspace therefore doesn't replace the bucket's key. The setup file creates the bucket's key together with the bucket and the IAM roles.